To call a current Claude model through Amazon Bedrock, a developer needs a prefixed identifier. Anthropic lists the bedrock-mantle endpoint's ID, or the inference profile ID when a model is served solely on bedrock-runtime. Claude Haiku 5.5 has no `global.` prefix and is `anthropic.claude-haiku-5-5`. The other three carry it: `global.anthropic.claude-sonnet-5-6` for Claude Sonnet 5.6, `global.anthropic.claude-opus-5-6` for Claude Opus 5.6 and `global.anthropic.claude-fable-5-2` for Claude Fable 5.2.